Shopify and Priceline are enterprise customers that Anthropic names as having commerce agents. Their agents let consumers use AI to search for what they want in plain language, find it, compare it and buy it. Anthropic places the two companies in a wider group: it says many of the world's largest retailers, marketplaces, e-commerce platforms and travel companies use Claude to build agents that make shopping easier.